**`oauth_client_id` on `platform_oauth_connection_granted`**

`oauth_client_id` is a string field on `platform_oauth_connection_granted`, the Claude Compliance API activity (`GET /v1/compliance/activities`) that records a member approving an OAuth app's request to connect. It holds the OAuth client ID of the app to which the connection was granted. The value takes one of two forms: a tagged ID written as `clid_…`, or an untagged UUID. A tagged ID may belong to an app that another organization registered.